**Q: In my Zoom Video SDK Flutter app I flip the mic and camera icons as soon as the button is tapped and leave it there. Isn't that enough?**

Not according to the partner-built Zoom plugin in Anthropic's knowledge-work-plugins repository. What you describe is optimistic-only state: the interface assumes that the action worked and never checks against an SDK event. The plugin's Flutter Video SDK event handling example says to avoid that.

Its guidance is to update UI state from two events, `onUserVideoStatusChanged` for video and `onUserAudioStatusChanged` for audio. The wording in the example is "update UI state from events (avoid optimistic-only state)." For your app, the change is to handle both events and set the mic and camera icons from them, so that a tap is no longer the only thing that determines what the icons show.